To stop everyone in a connected Slack workspace from being able to invoke Claude, which is Claude Tag's default in channels, someone with the Owner role changes a setting a few levels deep. The route begins under **Claude's access**, on the **Channels** tab. Among the rows there is one labeled **Slack**, and selecting it brings up the **Slack** page. The access restriction sits on that page's **Advanced** tab.